Thirteen tools with the prefix `documents_` and eleven with the prefix `entities_` add up to 24. Names in the larger group include `documents_edit_document` and `documents_move_item`, while the smaller group has names such as `entities_hybrid_search` and `entities_list_field_options`. Together they make up the tool list that the Claude marketplace shows for the Productboard connector, which links Claude to the Productboard product management platform.